**Version pinning for a LiteLLM gateway (Claude for M365)**

Version pinning is one of the steps for securing LiteLLM, a third-party proxy, before users of the Claude Office add-ins connect through it. Run a current stable release, and fix it to an exact version or image digest, not the `latest` tag. Upgrade whenever LiteLLM publishes a security fix. Staying on an older release is risky because those releases have known flaws, some of which let callers run commands on the gateway host.